**Does Anthropic publish anything official on moving an existing integration from an earlier Claude version to a current one, or do people just swap models and see what breaks?**

Official guidance exists. The Claude Platform documentation includes migration guides written for moving to the latest Claude models from previous Claude versions. They are organized by the model you are moving to. One guide covers Claude Fable 5.2 together with Claude Mythos 5.2, and Claude Opus 5.6, Claude Sonnet 5.6 and Claude Haiku 5.5 each have a separate guide. Pick your destination model first, then open the matching guide. Alongside it, the API overview gives detailed specifications, the Models overview has performance comparisons, and the Claude Platform release notes track API updates.